The `/context` command, typed in the prompt box of the Claude Desktop Code tab, prints a per-category breakdown of the session's context window in the chat. It works in both Code tab layouts. Each layout also has a clickable control. In the current layout, the context meter under the prompt box shows what is using the window by category; if the session details panel has a **Context** card, open that card instead. In the earlier layout, the usage ring next to the model picker opens a popover with context window usage.

```
/context
```